**Pretty new here! Which of my existing request settings get restricted once I give Claude Opus 4.5 a thinking budget? It uses tools, if that matters.**

It matters. A fixed budget means extended thinking (thinking type `"enabled"` with `budget_tokens`), and that narrows `tool_choice` to two values: `auto` and `none`. Any other setting has to be changed before you turn thinking on.

Look at your sampling settings next. `temperature`, `top_p`, and `top_k` are all limited while thinking is on, so values that worked without thinking may need adjusting. Finally, the Claude API's general rules for thinking with tool use apply to extended thinking too, on top of the `tool_choice` restriction, so your tool loop has to follow them.